**Can I tell from the API response whether Claude overwrote an existing file or made a new one? And which lines it changed in an edit?**

Yes to both. The `text_editor_code_execution` sub-tool of the Claude API's code execution tool returns a distinct result type for each operation.

A create returns `text_editor_code_execution_create_result`, whose `is_file_update` field says whether the file already existed. An edit returns `text_editor_code_execution_str_replace_result` with `old_start`, `old_lines`, `new_start`, `new_lines`, and `lines` in diff format:

```json
{
  "type": "text_editor_code_execution_str_replace_result",
  "old_start": 3,
  "old_lines": 1,
  "new_start": 3,
  "new_lines": 1,
  "lines": ["-  \"debug\": true", "+  \"debug\": false"]
}
```

The third type, `text_editor_code_execution_view_result`, comes from viewing a file and carries `file_type`, `content`, `num_lines`, `start_line` and `total_lines`.